Creating a new Compliance Access Key with `read:compliance_org_data` fixes a specific failure: an older key that gets 403 Forbidden on `GET /v1/compliance/organizations/{org_uuid}/settings` because the one scope it holds was retired. Before June 30, 2026, this effective organization settings endpoint of Anthropic's Compliance API demanded a scope of its own. You can no longer pick that scope, or have it granted, during key creation. Its name was `read:compliance_org_settings`.